`workspace_ids` and `group_by` are the arguments that make a Usage and Cost Analytics API query workspace-specific in the Anthropic Python SDK. The method, in the SDK's `beta` namespace, is `client.beta.organization.analytics.usage.list`. `workspace_ids` selects Claude Platform workspaces by their `wrkspc_` IDs, and `group_by=["workspace_id"]` breaks the results down by workspace. `time_bucket_width="1d"` produces daily buckets, while `starting_at` and `ending_at` take timestamps for the period.

```python
import anthropic

client = anthropic.Anthropic()

rows = client.beta.organization.analytics.usage.list(
    workspace_ids=["wrkspc_01JwQvzr7rXLA5AGx3HKfFUJ"],
    group_by=["workspace_id"],
    time_bucket_width="1d",
    starting_at="2026-09-01T00:00:00Z",
    ending_at="2026-09-08T00:00:00Z",
)
```